**`"updates"`: the display value that leaves reasoning out (beta)**

`"updates"` goes in the `display` field of `thinking` on a Claude Opus 5.6 Messages API request. It returns a summary of each progress update, the text between tool calls that exceeds a sentence or two, and the reasoning stays hidden. `"summarized"` would include reasoning summaries as well. This value is in beta, so the request must carry the `thinking-display-updates-2026-08-18` beta header. In Python:

```python
thinking = {
    "type": "adaptive",
    "display": "updates",
}
```